`close()` can be overridden in a custom driver for Claude's beta browser toolset to shut down your browser automation backend. The override calls `super().close()` before anything else, or `await super.close()` in the TypeScript SDK. Calling the parent first means no tool call is still using the browser at the moment it closes. The backend is closed afterward, as in this Python subclass method.

```python
def close(self) -> None:
    super().close()
    if not self.backend.closed:
        self.backend.close()
```